**Pre-flight checklist for a `group_by[]` list**

Run through these checks before a Usage and Cost Analytics API request groups by project or project tag, a beta capability that uses the beta header `analytics-usage-cost-2026-08-24`. A request that breaks any limit gets a `400` error. The sample list has seven entries:

```
group_by[]=claude_project_id
group_by[]=model
group_by[]=tags.claude_project[team]
group_by[]=tags.claude_project[region]
group_by[]=tags.claude_project[env]
group_by[]=tags.claude_project[app]
group_by[]=tags.claude_project[cost_code]
```

1. **Does the request group by project or tag?** `claude_project_id` produces a row per project, and `tags.claude_project[key]` produces a row per value of that tag. The sample has both, so the limits apply. A request that merely filters by project or tag is exempt.
2. **Is it within five dimensions?** The API allows five in `group_by`. `claude_project_id` uses one slot and project tags use none, so the sample counts as two.
3. **Is there another dimension?** Set aside `claude_project_id`, project tags, `cost_type` and `token_type`. Anything left is another dimension. Here, `model` is left.
4. **If so, is the bucket daily?** With another dimension, `time_bucket_width` must be `1d` or unset. Neither `1h` nor `1m` is supported.
5. **Do the range and tag count fit?** That combination permits 3 days at most and up to 5 project tags. The sample's five tags sit exactly at the cap.
6. **Is `ending_at` present?** Another dimension makes it required, and so does setting `time_bucket_width`.
7. **Is RBAC absent?** Remove `rbac_group_id` from the grouping and remove any `rbac_group_ids[]` filter.

The sample passes when it covers 3 days or less in daily buckets and includes `ending_at`.